Choosing between two related tools is guided by the tool descriptions themselves in Anthropic's mcp-builder example server for MCP (Model Context Protocol) TypeScript SDK v2. The lookup tool `example_get_user` says where IDs come from:

```typescript
description: "Get one Example user by ID. Use example_search_users to find IDs.",
```

The other tool's text ends with "Use example_get_user instead when you already have a user ID." It also explains that further pages are fetched by calling again with `next_offset`, and translates requests such as "Find people on the marketing team" into `query="marketing"`. That longer description belongs to `example_search_users`.